A freelance translator's headphones have died an hour before a client call. She has a spending limit, trusts one manufacturer, needs a built-in microphone, and cannot waste time on a product that turns out to be sold out.

Each of those constraints matches something in the Glovo listing in the Claude marketplace. The listing says that Glovo in Claude lets users refine results by budget, brand, features, ratings and their preferred stores. Her spending limit is the budget, the manufacturer is the brand, and the microphone is a feature. She can also narrow by ratings or keep to a shop she already likes. For the stock worry, the listing says users can view live availability, prices and store details. So she asks for headphones, refines the results by those criteria, and checks availability and price before choosing.